Before her AI trial begins, a project manager at a utility company is filling in a risk register and wants to know what usually goes wrong. Anthropic's Enterprise AI Transformation Guide notes that even well-designed pilots encounter obstacles, and it outlines four of the most prevalent.

They are user resistance and adoption gaps, data quality and availability issues, integration complexity with legacy systems, and scope creep, which arises when teams discover additional applications mid-implementation. The guide's case for listing them early is that anticipating common challenges and preparing response strategies prevents minor issues from derailing valuable initiatives. The project manager can enter all four in her register and write a planned response beside each one before launch. For scope creep, for example, the guide's response is a "next phase" backlog for new ideas.